Joining a Zoom meeting from a React component follows a fixed order: confirm that both the client ref and the container ref hold values, get `signature` and `sdkKey` from the backend, initialize, and only then join. Failures land in an error state, while success flips `isJoined` to true. Initialization passes `zoomAppRoot: containerRef.current`, `language: 'en-US'`, `patchJsMedia: true` and `leaveOnPageUnload: true`. The Zoom Meeting SDK Web Component View skill in anthropics/knowledge-work-plugins wraps this sequence in a `useCallback` named `joinMeeting`.

```tsx
const { signature, sdkKey } = await fetchSignature(meetingNumber);

await clientRef.current.init({
  zoomAppRoot: containerRef.current,
  language: 'en-US',
  patchJsMedia: true,
  leaveOnPageUnload: true,
});

await clientRef.current.join({ signature, sdkKey, meetingNumber, password, userName });

setIsJoined(true);
```